A slide-building tool expects a diagram from a remote server on every call. Occasionally its renderer crashes because the item it treats as a picture has no image data. A teammate suggests matching on the sentence that appears there instead.

The tool uses the MCP connector (beta, header `mcp-client-2026-11-21`), which connects the Messages API to remote Model Context Protocol (MCP) servers. The API sometimes leaves a tool's image out. The response carries on, and a `text` block takes the image's place for both the developer and Claude. That text reports the omission, but its wording can change, so string matching is fragile.

Checking `type` before treating a block as an image is the reliable approach. In Python, given a `response` from `client.beta.messages.create`:

```python
for block in response.content:
    if block.type == "mcp_tool_result":
        images = [item for item in block.content if item.type == "image"]
```